**Q: Replies in my app are short, so I cap output at 8,000 tokens. I also use the compaction beta for long sessions. Is that cap fine on Claude Opus 5.6?**

It's too low for any request that can compact. Claude Opus 5.6 writes long compaction summaries, and a small `max_tokens` can leave a summary cut off or missing altogether, however brief your normal replies are.

Use these minimums on requests where compaction (beta) can happen:

- At least 16,000 in general.
- At least 64,000 when effort is `xhigh` or `max`.

The parameter is `max_tokens` in the Messages API, `maxTokens` in the Java and PHP SDKs, and `MaxTokens` in C# and Go.